The PowerPoint XML Reference of the pitch-deck skill, part of the Pitch Agent in the anthropics/financial-services repository, is organized into seven topics: table implementation, arrow shapes, text boxes, shapes with fill, image insertion, connector lines and unit conversions. Its XML examples contain color values such as `E67E22` and `D35400`. The reference notes that these are placeholders and that they should be replaced with the brand colors of the template in use.